**Q: Our project pins a model. If I choose a different one with `/model` in Claude Code, do I lose my choice on restart? And how can I tell where the active model came from?**

Claude Code 2.1.117 (April 22, 2026) addressed both points. Selections made with the `/model` command began persisting across restarts, even when the project pins a different model.

That release also changed the startup header, which began showing when the active model comes from a pin. It covered two pin origins: a project pin and a managed-settings pin. A look at the header at launch therefore shows whether one of those pins supplied the model in use.